`TextCitation` is the union type of every entry in `TextBlock.Citations` in the Anthropic C# SDK, meaning it wraps one of several kinds of citation from a Claude response. A `switch` on `.Value` unwraps it, as shown below. Accessor methods are the alternative: `TryPickCitationCharLocation`, `TryPickCitationPageLocation`, `TryPickCitationContentBlockLocation`, `TryPickCitationsSearchResultLocation` and `TryPickCitationsWebSearchResultLocation`. Here `text` is a `TextBlock` from the response.

```csharp
foreach (var citation in text.Citations ?? [])
{
    switch (citation.Value)
    {
        case CitationCharLocation c:
            Console.WriteLine(c.CitedText);
            break;
        case CitationPageLocation p:
            Console.WriteLine(p.CitedText);
            break;
    }
}
```